**Comparison: Claude Mythos Vulnerability Work at KPMG and Anthropic's Enterprise Frontier Safeguards**

Anthropic's interview with Todd Lohr, KPMG US Vice Chair and Head of Client Technology & Innovation, published November 23, 2026, covers two security efforts that involve AI. They look for different problems and were at different stages.

**Vulnerability finding with Claude Mythos**

- What it targets: weaknesses in systems. Lohr said KPMG was using Claude Mythos to examine vulnerabilities across the enterprise.
- What follows: by his account, AI is then used to patch quickly and to secure the enterprise against what was found.
- Status: Lohr spoke of it as current work and said KPMG had built frontier AI cybersecurity services.

**Enterprise Frontier Safeguards (EFS)**

- What it targets: misuse of AI. Anthropic describes EFS as providing state-of-the-art detection of sophisticated misuse.
- What follows: Lohr said automated misuse review flags signs of serious misuse for KPMG's team to review.
- Data handling: Anthropic says EFS stays compatible with zero data retention (ZDR), under which neither Anthropic nor any cloud providers retain enterprises' data.
- Status: EFS was in public beta when the interview appeared on November 23, 2026. KPMG had an early look, and Lohr described its benefits in the future tense, saying it "will allow us to move faster, with confidence."

The first effort points AI at an organization's systems to find and close flaws. The second evaluates how AI systems are being used. The claims about the Mythos work are Lohr's, while the claims about EFS detection quality and ZDR compatibility are Anthropic's.